A game studio has put its level-metadata tools on a remote MCP server, and a gameplay programmer has ten minutes at a team demo to show Claude using them. She wants the smallest Python request that works, with no connection code of her own.

The MCP connector (beta) on the Claude Messages API fits, since Anthropic connects to the server on its side. A minimal call to Claude Opus 5.6 with the Python SDK looks like this:

```python
client.beta.messages.create(
    model="claude-opus-5-6", max_tokens=1024,
    betas=["mcp-client-2025-11-20"],
    mcp_servers=[{"type": "url", "url": "https://example/sse", "name": "example-mcp"}],
    tools=[{"type": "mcp_toolset", "mcp_server_name": "example-mcp"}],
    messages=[...],
)
```

She swaps in the studio's server URL and writes her question into `messages`. The call uses the `client.beta` namespace, `betas` turns the connector on, and the name `example-mcp` in the toolset matches the one in `mcp_servers`.